Update Google-Managed Data Controls is the endpoint in the Claude API's beta User Profiles API that changes a user profile's data controls for Claude on Google Cloud's Agent Platform. It turns a control on or off, or changes the encryption key or storage bucket set for a region.

```
POST /v1/user_profiles/{user_profile_id}/providers/google/data_controls
```

Controls and regions that the request leaves out stay as they are.